**Does Anthropic offer any training on Claude aimed at researchers? How big a time commitment is it, and do I get a certificate?**

Claude Academy has a course called AI Fluency for Scientists, currently labeled beta. It is a structured program on approaching your scientific work in an AI-fluent way. The course contains 40 lessons and takes about 3 hours from start to finish. There is no completion badge, so don't plan on collecting a credential at the end. What you take away is the practice itself and the things you build along the way, such as a benchmark for testing new models on your own tasks.